**Q: We sign in to Claude Code through a Claude apps gateway. How do I tell which account I'm using, and does logging out end the session on the gateway side as well?**

Claude Code 2.1.275 (September 17, 2026) addressed both points, each with a condition.

For the account: the release added the signed-in account to gateway sign-in. When the gateway names the account, you confirm it before the credential is saved, and the `/status` command shows it. That confirmation depends on the gateway supplying the name.

For logging out: `/logout` was updated for Claude apps gateway sign-ins so that it also ends the session on the gateway, but only on gateways that advertise token revocation.